Up to 30,000 characters of a successful Bash or PowerShell command's output reach Claude inline in Claude Code when the settings key for that limit is unset. The key can move the limit anywhere from `4000` to `128000` characters, and a positive integer outside that range is clamped into it. Its name is `bashOutputMaxChars` (v2.1.261 or later). If `BASH_MAX_OUTPUT_LENGTH` seems to do nothing, check for this key, because Claude Code disregards that environment variable once the key is set.